Whenever a commercial bakery opens another production site, its operations developer sorts the site's office staff into sets of people who share the same permissions in claude.ai. The HR system already knows who belongs where, and retyping it invites mistakes.

The bakery has a Claude Enterprise organization, so the Admin API can do this work: it manages the organization's groups as well as its members. A group connects members to custom roles, and groups belong to the parent organization, which holds the company's linked organizations.

The developer first obtains an Enterprise Admin API key. Such a key manages the organization only through the APIs that its scopes cover, so the scopes must fit the job. The sync program then calls the Admin API with that key. Anthropic documents managing Claude Enterprise members and groups under the heading User management.